`createStream` plus one `foreach` loop makes a minimal text-streaming program in the Anthropic PHP SDK for the Claude API. The method returns a stream of events, and the loop echoes the text fragments among them. The named arguments require SDK v0.5.0 or later.

```php
use Anthropic\Messages\RawContentBlockDeltaEvent;
use Anthropic\Messages\TextDelta;

$stream = $client->messages->createStream(
    model: 'claude-opus-5-6',
    maxTokens: 64000,
    messages: [
        ['role' => 'user', 'content' => 'Write a haiku'],
    ],
);

foreach ($stream as $event) {
    if ($event instanceof RawContentBlockDeltaEvent && $event->delta instanceof TextDelta) {
        echo $event->delta->text;
    }
}
```